**I'm new to this, but I assumed data network effects and workflow lock-in were two names for the same advantage. Doesn't Anthropic's Founder's Playbook use them interchangeably?**

No, the guide treats them as two different kinds of defensibility at the Scale stage. Compounding data network effects make a product harder to replicate: usage produces behavioral data that improves the product, and the guide argues that a copycat can't recreate that data. User workflow lock-in makes a product harder to leave, because customers have embedded it in how they work day to day.

One is about what a competitor can copy, and the other is about what it costs an existing customer to switch away. "The Founder's Playbook: Building an AI-Native Startup" gives each its own exercise to run with Claude.